**The lifecycle endpoints for telemetry destinations in the Claude API**

A telemetry destination is an OpenTelemetry destination, registered for an organization, to which the Claude API exports spans. The endpoints that manage these destinations share the base path `/v1/organizations/telemetry_destinations`, and five operations cover a destination's life from registration to removal.

```
POST   /v1/organizations/telemetry_destinations
GET    /v1/organizations/telemetry_destinations
GET    /v1/organizations/telemetry_destinations/{destination_id}
POST   /v1/organizations/telemetry_destinations/{destination_id}
DELETE /v1/organizations/telemetry_destinations/{destination_id}
```

The first two operations act on the collection. A `POST` to the base path registers a new OpenTelemetry destination for the organization. A `GET` on the same path returns the organization's destinations with the newest first, and the list can optionally be narrowed to the destinations that cover given workspaces.

The other three address a single destination by its `destination_id`. Reading it with `GET` returns three kinds of information: its configuration, its state, and its most recent delivery results. Updates use `POST` on that path, and an update can change the destination's settings, its state, or which workspaces it covers. `DELETE` removes the destination, and its workspace list is deleted along with it.

What the exported spans contain depends on the destination's content mode, described by the type `TelemetryDestinationContentMode`. It has two values, `"metadata_only"` and `"content"`. The OpenTelemetry export guide explains what the spans hold in each mode.